Omar's browser-based bot has to enter a board-game club's Zoom meeting that admits only authenticated users. His server already produces a user credential, and he is looking for the place to pass it.

That credential is the ZAK token (Zoom Access Key), and it goes in the `zak` parameter of `ZoomMtg.join()` in the Zoom Web SDK. The bot authentication reference in the Zoom plugin, from Anthropic's knowledge-work-plugins repository, shows the full call:

```javascript
ZoomMtg.join({
  signature: signature,      // JWT signature (always required)
  sdkKey: clientId,
  meetingNumber: meetingNumber,
  passWord: password,
  userName: "Meeting Bot",
  zak: zakToken,             // ZAK token for authenticated join
  success: (success) => console.log('Joined'),
  error: (error) => console.error(error)
});
```

The ZAK does not replace the JWT `signature`, which every Meeting SDK join requires. It sits alongside that signature and the `sdkKey`, `meetingNumber`, `passWord` and `userName` parameters. Omar should note the capital W in `passWord`.